Time until the user first sees anything is the measurement to use when testing a streaming or thinking-display change on the Claude API. Two more timings belong next to it: time to first text and time to finish. They are needed because a display setting can push back the arrival of the answer itself. Timing is not the whole test either. The application's eval, its check on answer quality, is run for these changes just as for any other latency change.